**Q: Where do join keys and company jargon go in a skill generated by data-context-extractor?**

They go in two neighboring places in the template used by the data-context-extractor skill, part of the data plugin in Anthropic's anthropics/knowledge-work-plugins repository. Join keys belong in the Entity Disambiguation section, which records relationships between entities and gives the relationship type and the join key for each pair:

```markdown
- [ENTITY_1] → [ENTITY_2]: [RELATIONSHIP_TYPE] (join on [JOIN_KEY])
```

Jargon belongs in the Business Terminology section, a table with the columns Term, Definition and Notes. The Notes column holds context or gotchas. Acronyms go in the same table, each with its full name and an explanation, in the form `[FULL_NAME] - [EXPLANATION]`.